A seat tier's **Limit** in Claude for Government is the number of seats allocated to the organization for that tier, and it works as a ceiling. The organization cannot assign more users to the tier than the **Limit** allows. If a tier's **Limit** is 25 and 25 users are already assigned, a further user cannot be put on it. Self-managed tiers, which are created and edited on the Tiers page, are the exception: such a tier has no **Limit** unless one is set for it.